**The `user.interrupt` event**

`user.interrupt` is the Claude Managed Agents (beta) event that stops a session's model response immediately. A tool call that is already running can complete first. The session then goes `idle`, unless a workflow run keeps it `running`, and it resumes on your next message. The event ends no workflow run, and it does not undo anything the agent has already done or sent.